`cache_creation_input_tokens` and `cache_read_input_tokens` serve as the check for a silent failure in Claude prompt caching. A prompt shorter than the model's minimum length is processed uncached even when marked for caching, and no error comes back. If both fields in the response `usage` are 0, nothing was cached, likely because the prompt is too short. In Python, print them from a Messages API response:

```python
print(response.usage.model_dump_json())
```

Java and PHP name the fields `cacheCreationInputTokens` and `cacheReadInputTokens`; C# and Go name them `CacheCreationInputTokens` and `CacheReadInputTokens`.